**Q: Why did Cox Communications settle on Claude over other models?**

Cox runs primarily on Amazon Web Services (AWS), which made Claude the natural default, and the team confirmed the choice with side-by-side comparisons on its own use cases. That account comes from a Claude case study dated June 29, 2026. Eric Pace, who leads Cox's AI Center of Excellence, said, "If you're going to work in AWS, use Anthropic by default." His reasoning was that the outputs are more aligned to the business problems Cox is trying to solve and to its responsible AI principles. The case study adds that for Cox, a 128-year-old family business, the responsible-AI focus mattered as much as performance.